Slow backends and uneven networks can hide how long the model itself takes, and nondeterminism makes a single run unreliable. One way to remove those effects when testing an agent on the Claude API is to replace real tools with simulated ones, hold network time constant for each call, and repeat the task set. The resulting numbers exclude the delay that your own services and network will contribute. The eval in the Claude Cookbook's latency optimization guide works this way, with three rounds over its 154 tasks.